**Getting a fresh instance of an in-process SDK MCP server**

Outside a cloud session, a TypeScript Agent SDK app starts a new instance of an in-process SDK server by leaving it out of one update and including it in the following one. Simply naming it again is not enough: a server registered earlier, via `mcpServers` or a prior call, holds on to its existing instance and timeout. What a repeat mention can alter is policy, since supplying a `tools` policy list, including an empty one, overwrites the current policies. Both updates are made with `setMcpServers()`.